The founder of a small meeting-notes app has one AWS account for eligible business customers and is also the admin who can accept Anthropic's terms. He wants those customers' Claude requests on Amazon Bedrock to go unstored and prefers a browser to scripts.

He can request zero data retention (ZDR) for end customers from the Amazon Bedrock console. Signed in to the AWS account being set up, he opens **Trusted access programs** and does the following:

1. Find the **Zero Data Retention for Platforms** card and click **Request access**.
2. Click **Generate token** and copy the application token it produces.
3. Click **Continue to Anthropic**, which makes AWS open the Anthropic Verification Portal.
4. Paste the token when the portal asks for it, and click **Continue**.

Should the page lack the program or the **Request access** button, the AWS CLI is the way to make the request.